Mei, a data scientist, uses Claude Desktop on 3P with Vertex AI and has never been given a service-account file. She now wants to run Code sessions over SSH on a macOS machine in the lab and is unsure which Google credentials the remote session will pick up.

In her deployment, `inferenceVertexCredentialsFile` (the managed-configuration key for a service-account JSON file path, available since version 1.2581.0) is unset. In that case, Code sessions over SSH to a Linux or macOS host use the file that this command leaves on the host:

```
gcloud auth application-default login
```

Mei therefore runs the command on the lab machine itself, since the file that counts is the one on the remote host. Leaving the key unset also means that Claude Desktop uses Application Default Credentials in place of a service-account file.